Excel, Word and PowerPoint in Office for the web don't inject the bridge for nested app authentication (NAA), so the Claude Office add-in falls back to a single-page application redirect there: `https://pivot.claude.ai/msal-redirect.html`. Desktop Office and Outlook web work differently, signing in through the NAA broker. An `AADSTS50011` error at sign-in is what happens when the broker's URI is missing from the customer's Entra app registration, and that URI is `brk-multihub://pivot.claude.ai`, as the claude-for-msft-365-install plugin notes.